**Unsupported effort levels in Claude Code**

An effort level sets how much a model reasons, and not every model offers every level. When the level you set isn't supported by the active model, Claude Code falls back to the highest level that the model does support at or below your choice. Setting `xhigh` on Opus 4.6, for example, runs as `high`. Separately, the levels that a model offers can be capped by your organization or by your own settings.